A genealogy society set a $300 monthly ceiling on a tool that transcribes old letters. A volunteer uploaded a whole archive at once, the month's total landed above $300, and the treasurer suspects a bug.

This is how an app's spend cap behaves in Linked billing, the beta Claude Platform feature that bills an app's usage to the customer's Claude organization. Anthropic still serves the request that crosses the cap, and requests already running finish. The total can therefore end above the cap, and by more when many requests run at once, as with a bulk upload.

After that point, requests billed to the society are refused. The refusals last until 00:00 UTC on the first day of the next month, unless the society raises or removes the cap sooner.